**Q: Any real numbers on tokens saved when Claude calls tools from code?**

Yes. The Claude Cookbook tutorial on Programmatic Tool Calling (PTC), published November 24, 2025, ran the same team expense analysis two ways with `claude-sonnet-4-6`. PTC is the Claude API approach in which Claude writes code that calls tools inside the code execution environment. Traditional tool calling consumed 110,473 total tokens. The PTC run consumed 15,919, an 85.6% reduction. Those figures come from one example built on a mock expense API that was designed to require multiple invocations and return large results, with up to several hundred metadata-heavy expense records per employee. The savings came from processing those records in code instead of sending them through the model's context window.